A subtitle-editing service tuned its glossary-lookup agent on `claude-opus-4-7` and doesn't want to change models this quarter. The team does want to retire its hand-built code for running tool calls, and someone worries that the automatic option works only with newer models.

The tool runner in Anthropic's SDKs (beta) executes tools when Claude calls them and handles the request/response cycle. Six Claude 4-generation models support it:

- `claude-opus-4-8`
- `claude-opus-4-7`
- `claude-opus-4-6`
- `claude-opus-4-5-20251101`
- `claude-sonnet-4-6`
- `claude-haiku-4-5-20251001`

Since `claude-opus-4-7` is among them, the team can keep it. In the Python SDK, that means passing `model="claude-opus-4-7"` to `client.beta.messages.tool_runner(...)` along with `max_tokens`, `tools`, and `messages`.